**Q: Claude Tag complains about the hostname's region on an AWS call. How does it decide which region to sign for?**

From the hostname. Agent Proxy, which signs Claude's requests with your federated AWS role's credentials, reads both the AWS service and the signing region there. Apart from certain services it signs with no region, the region must be the last label before `amazonaws.com`:

```
service.region.amazonaws.com
my-bucket.s3.us-east-1.amazonaws.com
api.ecr.us-east-1.amazonaws.com
```

A hostname with no usable region produces HTTP 502 with `injection failed`, even though the sign-in succeeded. Have Claude use the service's regional endpoint, `service.region.amazonaws.com` (for S3, `bucket.s3.region.amazonaws.com` also works), and make sure that host is in the connection's **Allowed hosts**.